# Decision guide: missing packages in a Claude Code plugin

When a Claude Code plugin's dependency install leaves no `node_modules` directory, both `/plugin` and `claude plugin list` attach a note to that plugin. The plugin still loads, but any part that needs the missing packages may not work. The note's wording tells you whether a retry is worthwhile.

| Note | What it means | Does updating help? |
| :- | :- | :- |
| `The packages it lists are not installed` | The install can run but didn't finish, for example because it failed or timed out | Updating retries the install |
| `were not installed, because ...` | The install can't run, and the note names why | Not while that reason stands |

**If the note says `are not installed`,** run the `claude plugin update` command that the note gives in your shell, or update the plugin from `/plugin`:

```shell
claude plugin update formatter@my-marketplace
```

A failed retry prints the cause. One exception applies: while `CLAUDE_CODE_DISABLE_NONESSENTIAL_TRAFFIC` is set, `claude plugin update` and `/plugin` both skip the retry and report that the plugin is at its latest version.

**If the note says `were not installed, because ...`,** read the reason to see who has to act:

* When the reason is the lockfile itself, such as a Yarn, pnpm, or `bun.lockb` lockfile, the plugin's author has to replace it.
* When the lockfile's package manager isn't installed on your computer, install that package manager and then update the plugin.